An associate at a buyout fund faces a seller's document collection, a financial model to build and a committee memo due Friday. Meanwhile the operating partner wants a better view across the companies the fund already owns. Anthropic's guide "The AI Investment Firm" covers both for private equity firms. It recommends starting with Claude on data-room reading, the deal model and the investment-committee memo, which match the associate's week. For the operating partner, the guide lists two processes distinctive to private equity: portfolio monitoring across companies, and bringing the firm's playbook into the portfolio companies. The guide ties starting points to where a firm's people spend their hours, and for private equity it places them in deal work.